`code`, the callback value that a customer's approval produces in Linked billing (beta, Claude Platform), lasts 5 minutes. Exchange it as soon as the callback passes your checks. Three things accompany it: the PKCE code verifier, which is the random secret your back end created to prove that it started the approval; the same redirect URI that your pushed authorization request carried; and a client assertion.